**`Agent terminated early due to an API error` with a refusal message**

Seeing this error alongside a refusal in Claude Code can mean a safety classifier flagged a subagent's request. Built-in and custom subagents launched through the Agent tool don't stop to ask you about a flag. The failure can arise in two ways: no fallback model is available, whatever your setting, or you picked **Ask each time** for **Switch models when a message is flagged** in `/config`. Under **Switch automatically**, or before any choice is made, the subagent's request can instead re-run on an available fallback model while the session keeps its own model.